**Which create tools does the Claap plugin expose to Claude?**

The Claap plugin's listing in the Claude marketplace shows nine tools whose names begin with `create_`:

```
create_admin_automation
create_company_field
create_company_view
create_contact
create_contact_view
create_deal_field
create_deal_view
create_recording_field
create_recording_view
```

Three of them are named for fields, covering companies, deals and recordings. Four are named for views, covering companies, contacts, deals and recordings. The remaining two are `create_contact` and `create_admin_automation`. These names line up with Claap's statement that Claude can act through the plugin, including by creating AI fields and views.